When the code execution tool is given parameters that are not valid, the Claude API reports the problem within the response content. For programmatic tool calling, where Claude's script invokes your tools and `code_execution_20260120` or newer is required, the place to check is the error form of the `code_execution_tool_result` block. Read its `error_code` field: for this failure, the value is `invalid_tool_input`.